A TypeScript developer working on a library-renewal bot hit a startup error after turning on script execution. To quiet it, she passed `null` as the approval hook. The program now starts cleanly, but Claude can't do anything in the browser: clicks, typing and navigation all come back refused.

This is how the beta browser toolset in Anthropic's TypeScript SDK treats `confirm: null`. The toolset connects Claude's browser use tool to your driver, and its constructor normally raises a configuration error when `javascript_exec` or `file_upload` is enabled without a `confirm` callable. Passing `null` avoids that error, but the SDK then refuses every call to any member (browser action).

She needs a real function that returns `true` or `false`:

```typescript
const browser = new MyBrowser(backend, {
  configs: { javascript_exec: { enabled: true } },
  confirm: confirmCall,
  urlPolicy
});
```

`MyBrowser` is her driver class, `confirmCall` her approval function, and `urlPolicy` her URL check.